**Our people use the terminal, Claude Desktop and Cowork, all signed in through the Claude apps gateway. Do I need three separate usage queries per team?**

One query does it. Claude Desktop and Cowork sessions signed in through the gateway put `user.email` and `user.groups` on their telemetry, alongside `enduser.id`. Terminal Claude Code sessions carry those same two attributes, so filtering on either covers all three. `user.groups` holds the user's identity provider (IdP) groups as a comma-separated list.

Both attributes need Claude Code v2.1.265 or later on the gateway server, and `user.groups` additionally needs Claude Desktop 1.24012 or later on each developer's machine. The gateway omits `user.groups` from Desktop and Cowork telemetry when the list exceeds 255 characters once percent-encoded or a group name contains a comma or equals sign.